**Q: Same prompts, word for word, but the token counts went up after we moved from Claude Haiku 4.5 to 5.5. Did we break something in our logging?**

Higher counts are expected here. Claude Haiku 5.5, launched on October 7, 2026, came with a tokenizer that produces more tokens for the same text. A tokenizer splits text into the tokens that get counted, so identical wording yields a larger number on `claude-haiku-5-5`. The release notes listed this among the changes that code meets when migrating from Claude Haiku 4.5. Token figures you recorded on Claude Haiku 4.5 don't carry over, so measure your prompts again on Claude Haiku 5.5.